**Campfire's reported customer results**

Campfire, an accounting software provider for high-growth tech companies, is the subject of an Anthropic case study that reports three time savings for customers of its Claude-powered platform. Close times fell by three days per month on average. Time spent on bank reconciliations dropped by 90%, and time spent on reporting dropped by 50%.